`RGBToYUV420` in the Zoom plugin's Send Raw Video example for the Windows Video SDK (anthropics/knowledge-work-plugins) expects its input buffer in BGR order, despite the RGB in its name. Every pixel occupies 3 bytes, starting at index `(y * width + x) * 3`. From there the function takes blue at offset 0, green at offset 1 and red at offset 2.

```cpp
int rgbIndex = (y * width + x) * 3;
int R = rgb[rgbIndex + 2];  // BGR order
int G = rgb[rgbIndex + 1];
int B = rgb[rgbIndex + 0];
```